Developers with API accounts who connect to remote Model Context Protocol (MCP) servers directly from Anthropic's Messages API are the audience for a beta dated December 18, 2026. For them, an image returned by a tool on one of those servers can reach Claude as an image, not as a line of text. The beta is a change to the MCP connector, and the Claude changelog files it under the API account type.